17 U.S.C. §512(c)(3)(A)(vi) is the provision that the takedown skill in the ip-legal plugin (GitHub repository anthropics/claude-for-legal) treats as the perjury statement of a DMCA takedown notice. As the skill quotes it, the notice must include "a statement that the information in the notification is accurate, and under penalty of perjury, that the complaining party is authorized to act on behalf of the owner of an exclusive right that is allegedly infringed." The skill raises this requirement in Step 5 of its send mode, the step that comes just before the notice is drafted.